**Q: A colleague told me the Writing Skills plugin for Claude is just a pack of 16 personas. Correct?**

No, that description misses more than half of it. The total of 16 is right, but character voices account for only 7 of the skills in Writing Skills, a plugin listed in the Claude marketplace. The remaining 9 are what the listing calls measurable frameworks, and it gives plain language, ASD-STE100, AP journalism, GOV.UK and Orwell's rules as named ones. The split is therefore 9 frameworks plus 7 voices. All 16 are described as production writing-style skills for AI agents and are delivered as portable SKILL.md files.